A solutions architect, Goran, is writing a design document for automatic sign-in to his company's Claude connector. A reviewer comments that the document should cite the specifications behind the flow so that engineers can read the originals.

Enterprise Managed Auth, available on Claude Team and Enterprise plans, rests on two references. The flow, in which Claude trades a signed assertion for an access token at the connector's authorization server, is defined by the MCP enterprise managed authorization extension at `https://modelcontextprotocol.io/extensions/auth/enterprise-managed-authorization`. The identity assertion itself, a signed JSON Web Token, is based on the Identity Assertion JWT Authorization Grant (ID-JAG), found at `https://datatracker.ietf.org/doc/draft-ietf-oauth-identity-assertion-authz-grant/`. Goran cites the MCP extension in his section on the overall flow and ID-JAG in his section on the token.